`budget` is a read-only attribute of the `anthropic_beta_deployment` data source in the Anthropic Terraform provider (public beta). It is a spend ceiling stamped onto each session created from a Claude Managed Agents deployment, and it is absent when no budget is set. Inside it, `budget.limit.max_list_cost` is the maximum list cost a session may accrue. List price is used regardless of any negotiated discount, so the cap fires at or before the actual charge.

```hcl
output "budget" {
  value = data.anthropic_beta_deployment.example.budget
}
```